Zoom User Authorization uses a General app and the grant type `authorization_code`. In industry terms it is the Authorization Code Grant, also called three-legged OAuth because a user takes part alongside the client and server. The Zoom plugin's `zoom-oauth` skill recommends it for apps built for other users or accounts when the device has a browser. PKCE (Proof Key for Code Exchange) is added if the app is a public client, one that cannot keep secrets, such as a mobile app.